**Typing a handler from the schema that validates it**

An MCP tool handler needs a type for its parameters, and those parameters need validating before use. In the sample tool of the mcp-builder Node/TypeScript guide (anthropics/skills, MCP TypeScript SDK v1), one Zod schema covers both needs. Validation is left to the schema, so the handler, declared as `async (params: UserSearchInput) => {...}`, makes its API request with validated values such as `params.query`. The type `UserSearchInput` is derived from the schema with Zod's `z.infer`:

```typescript
type UserSearchInput = z.infer<typeof UserSearchInputSchema>;
```